# Set in the request or set by an administrator? Features of Claude Platform on AWS

Anthropic operates both Claude Platform on AWS and the first-party Claude API, so most new features reach the AWS offering with no separate integration step. Parity is full except for the listed feature limitations. The features below fall into two groups.

**Used directly from application code**

A reporting service can produce PowerPoint, Excel, Word and PDF files with the pre-built Agent Skills, which work with no extra setup. It selects them, or custom Skills, through `container.skills`. The service can also use any tool use capability, run code in Anthropic's managed sandbox with the code execution tool, stream over SSE, submit batches, and reuse uploads through the Files API.

Beta features are requested with the `anthropic-beta` header. Adaptive thinking, the effort parameter and, where a model supports it, extended thinking accept their Claude API parameters. Prompt caching lowers cost and latency for repeated tools, system prompts and message history, with a 5-minute TTL, a 1-hour TTL and automatic caching.

**Prepared by an administrator**

The Compliance API is switched on in the Claude Console, which takes both the Admin role and the `UpdateComplianceSettings` IAM action. From then on, its Activity Feed and the beta Safety Cases API are reachable with AWS credentials.

A customer-managed encryption key (CMEK, AWS KMS only) is registered and then attached to a workspace, in the Claude Console or through IAM-authorized external key endpoints. Attaching performs an encrypt/decrypt round, the only validation, so policy errors appear then and not at registration.